**My coworker manages our connector listing on claude.ai and I'm the Console Admin. Can we split the review request between us?**

**Answer:** The two roles have to sit on a single Claude account. To find the connector in the Claude Console and request review of its **Continue with Claude** sign-up (part of the signing in with Claude beta), that account needs:

* The Admin role in the Console organization.
* A role that manages the listing in the claude.ai organization that owns it.

If the claude.ai organization is on a Team or Enterprise plan, the second role should be Owner or Primary owner. Making yourself a claude.ai Admin won't help, because that role can't manage listings, and a custom role might not work either.